Code that signs users in with Claude (a Beta Service) from your product needs five adjustments before it serves your connector. Drop `offline_access` from `scope`, and take no value from the authorization request that Claude sent you. Send the redirect URI that targets your authorization server. For `state`, skip the sample-generated value and use the random value that you saved Claude's request under, keeping your `nonce` and code verifier under it too. The result is the connector's sign-in request to `auth.claude.com`.